Inference hooks, the feature that lets a compliance team inspect content and enforce policy before it reaches Claude, is generally available to Enterprise plans. Its coverage extends across the Enterprise product line: Claude, Claude Code, Cowork, and all other Claude Enterprise products. An Enterprise organization whose employees use several of these products has the feature available in each of them.